Hobbyists who buy from a 3D printer manufacturer often ask its Claude support chatbot why a print came loose from the bed. A good answer runs through leveling, temperature and cleaning, so it is long, and the chat shows only a spinner until the last word has been generated. Some visitors assume the page has frozen.

Streaming is the fit for potentially lengthy responses like these. Users receive the answer progressively instead of waiting for the whole response to be generated, which reduces perceived response time and can improve engagement and satisfaction. The hobbyist reads the leveling advice while the rest is still being written.

The manufacturer's developer would use the Anthropic Streaming API, prepare the front end for incoming chunks of text, and display every chunk on arrival. The full response should also be saved, so a visitor who navigates away can view it on return.